**Running a tracker and markdown files side by side**

A spec or a ticket can exist both in a team's current tool and as markdown in git, provided one copy is chosen as the source of truth and the two are linked. That choice is made artifact by artifact, and linking begins by connecting every record to its commit. No wholesale move into markdown is required. Louis Claxton, Reshmi Krishna and Bernard Park gave this advice on December 17, 2026, in Anthropic's article "The path to an AI-native SDLC: where and how to start," which covers getting started with an AI-enabled software development lifecycle.